**One plugin reads its files, another can't**

On the same managed laptop, Aiko's testing plugin works in local Claude Desktop Code sessions. A second plugin, from a marketplace that she added from a folder on her disk, leaves Claude unable to open its reference files.

Her device has `disableSideloadFlags` set to `true`, and both install folders sit outside `allowedWorkspaceFolders`, the list of folders that Claude works in. With that flag on, Claude's Read, Grep, and Glob tools can read such folders in a local session for two groups:

* Plugins that the device's Claude Code managed settings set to `true` under `enabledPlugins`
* Plugins that users install from marketplaces (Claude Desktop 7.37095.0 or later), other than marketplaces in `allowedPluginMarketplaces` and marketplaces added from a local folder or file

Her second plugin falls under the exception. Her administrator can turn it on under `enabledPlugins` after reviewing it.